**A pairing session: two roles for a Claude Managed Agents deployment on AWS**

Priya was building on Claude Platform on AWS. Her application created agents and sessions and also called the Messages API, while a separate worker process ran a self-hosted sandbox. She had attached `AnthropicInferenceAccess` to both IAM roles and asked Tomas why creating an agent was refused.

"That policy has no Managed Agents write action in it," Tomas said. "Create, update, archive, delete, process and rotate are all missing."

"What else is missing?"

"File creation and deletion, skill management, user profile management and workspace mutation. Encryption key management and telemetry destination management are left out too."

Priya asked what her choices were. Tomas listed the five policies that AWS manages: `AnthropicFullAccess`, `AnthropicReadOnlyAccess`, `AnthropicInferenceAccess`, `AnthropicLimitedAccess` and `AnthropicSelfHostedEnvironmentAccess`. He added that each applies to `Resource: "*"`.

"Your application needs inference and the Managed Agents actions together, so it gets `AnthropicLimitedAccess`. That is everything in `AnthropicInferenceAccess` plus all actions for agents, sessions, environments, vaults, memory stores, webhooks and self-hosted environment work. It also carries `AssumeConsole`, the action for opening the Claude Console, but only conditionally."

"Should the worker get the same one?"

"It covers the work actions, but a tighter fit exists. `AnthropicSelfHostedEnvironmentAccess` is the narrowest managed policy that can run a sandbox worker. It allows `ProcessEnvironmentWork`, `GetEnvironment`, `GetSession`, `UpdateSession`, `GetSkill` and `CallWithBearerToken`. Put it on the principal that the worker authenticates as."

Priya detached the inference policy from both roles, gave the application `AnthropicLimitedAccess`, and gave the worker `AnthropicSelfHostedEnvironmentAccess`.